A developer adding a system prompt to a Claude API call needs to know where in the request it belongs. For the beta Create a Message endpoint, `POST /v1/messages`, the conversation turns are listed in the `messages` array, while the system prompt can be supplied through a parameter of its own at the top level of the body. The name of that parameter is `system`.